**Q: I've practiced long enough to know statutes are often murky. How does reg-gap-analysis deal with a provision that reads two ways, and does it make the fixes afterward?**

It doesn't claim an authoritative interpretation. When a regulation is unclear, the reg-gap-analysis skill in Anthropic's privacy-legal plugin (claude-for-legal repository) tells Claude to say so, set out the possible readings, identify the conservative one and suggest outside counsel if the issue is material. The skill's wording is:

> "Section X could be read as [A] or [B]. [A] is the conservative read. Suggest outside counsel if this is material."

As for fixes, the skill plans them but does not implement them. Its remediation plan lists gaps, fixes, owners and dates.